A task entry in the Claude Cookbook "Tool evaluation" report (Python notebook, published September 10, 2025) records one evaluation task in eight parts. Six are fields, and two are text the agent wrote: a Summary of its steps and Feedback on the tools. Correct shows ✅ or ❌. Tool Calls is a JSON object keyed by tool name, holding a `count` and a list of per-call `durations`.

```python
TASK_TEMPLATE = """
### Task
 
**Prompt**: {prompt}
**Ground Truth Response**: `{expected_response}`
**Actual Response**: `{actual_response}`
**Correct**: {correct_indicator}
**Duration**: {total_duration:.2f}s
**Tool Calls**: {tool_calls}
 
**Summary**
{summary}
 
**Feedback**
{feedback}
 
---
"""
```